Before writing any code for a school's quiz generator, a developer wants to confirm from her terminal that the Amazon Bedrock token she received works. The `ant` CLI does this in one command, reading the bearer token from `AWS_BEARER_TOKEN_BEDROCK`:

```bash
AWS_BEARER_TOKEN_BEDROCK="your-bearer-token" \
  ANTHROPIC_BEDROCK_REGION=us-west-2 \
  ant messages create \
    --model us.anthropic.claude-opus-5-6 \
    --max-tokens 1024 \
    --message '{role: user, content: "Hello!"}'
```

Some settings take precedence over the region and can send the request elsewhere, so they stay unset: `ANTHROPIC_API_KEY`, `ANTHROPIC_AUTH_TOKEN`, an `ant` profile, Workload Identity Federation variables and settings for other cloud platforms. Running `ant auth status` with the same region should show the `Bedrock` row marked `(active)`.

Claude Opus 5.6 is a Covered Model whose data retention requirement must be met first. Models numbered 4.6 or lower don't support the CLI's default API version on Bedrock and need `anthropic_version` set to `bedrock-2023-05-31` in a request body on stdin.